The VS Code extension for Claude Code gained several controls in version 2.1.277. The panel menu got a Sign out row, with `/logout` as a typed command. Responses got a Copy response button and a typed `/copy`. The agent map, opened with `/tasks`, now lists background shells and other running tasks, each with a Stop. The Archived sessions group has an "Unarchive all" action. Session cost and token usage appear in the Account & usage dialog and the session manager where plan limits do not apply (Vertex, Bedrock, Foundry, API key).